For a plugin marketplace's header-generating command to run unprompted in Claude Code, even while the marketplace refreshes in the background, it can be declared in one of three kinds of file. The declaration is a `headersHelper` on the marketplace's `url` source, and the qualifying files are a managed settings file on the machine, the user's own settings, or a file passed with `--settings`.